**Grouping local transcript messages by serving model**

Grouping the messages of a Claude Enterprise local session by the model that served them leaves some messages without a group. User messages have no serving model. Assistant history asserted by the client and markers generated by the Compliance API endpoint were not produced by a model, and the server of unavailable content is not known; all of these have the `provenance` field set. Only assistant turns captured from the Claude API can be assigned, and for those the `model` field holds the name, while everywhere else it is `null`.